In a no-code automation builder, a recruiter's developer can edit the system prompt and nothing else: the tool loop belongs to the vendor. The onboarding agent, built on Claude Fable 5.2, creates accounts and books orientation slots for minutes at a time without a word.

The usual remedy is a reminder that the harness appends mid-run as a system message after several silent steps. That route is closed when the harness can't be modified, or when the platform offers no mid-conversation system messages. For both cases there is a fallback, a single sentence in the system prompt:

```text
Every few tool calls, give the user a one-line update on where things stand.
```

Anthropic tried this sentence on workflow automation tasks, where it cut most of the long silent stretches from Claude Fable 5.2. Introduce it in new conversations rather than in stored ones that get resumed.